Chaser is a project management and task app that appears as a plugin in the Claude marketplace. The app is Slack-native, meaning that it runs inside Slack rather than alongside it. Its listing sums up the purpose in one line: "Task management and project tracking inside Slack". The intended users are teams that already work in Slack.